**Read-only scope in the observability agent**

The observability agent in the Claude Cookbook notebook of September 12, 2025 (Python Claude Agent SDK, `claude-opus-5-5`) states its read-only scope in the prompt, which ends: "Do not create issues or PRs - this is a read-only analysis." The tool settings do not express that limit. `allowed_tools` names the GitHub MCP (Model Context Protocol) server, and `disallowed_tools` contains four entries, none of them a GitHub tool:

```python
allowed_tools=["mcp__github"],
disallowed_tools=["Bash", "Agent", "WebSearch", "WebFetch"],
```